**`client.Organization.ExternalKeys.New` and `List` (Go)**

`client.Organization.ExternalKeys.New` creates an external key in the Anthropic Go SDK (anthropic-sdk-go). It sends POST /v1/organizations/external_keys with an `anthropic.OrganizationExternalKeyNewParams` body and returns `*anthropic.ExternalKey`. Its companion, `client.Organization.ExternalKeys.List`, sends GET to the same path with an `anthropic.OrganizationExternalKeyListParams` query and returns `*pagination.PageCursor[anthropic.ExternalKey]`. A context is the first argument of each, and an `error` is the second return value.

```go
// body:  anthropic.OrganizationExternalKeyNewParams
// query: anthropic.OrganizationExternalKeyListParams
externalKey, err := client.Organization.ExternalKeys.New(ctx, body)
page, err := client.Organization.ExternalKeys.List(ctx, query)
```